**We provision everything by script. If I skip the Console wizard and use the Admin API, does the GitHub Actions federation config look different?**

The values are identical. For Workload Identity Federation between GitHub Actions and the Claude API, the federation issuer and the federation rule take the same settings whether you type them into the Claude Console wizard or send them to Anthropic's Admin API.

The issuer is this either way:

```json
{
  "name": "github-actions",
  "issuer_url": "https://token.actions.githubusercontent.com",
  "jwks": { "type": "discovery" }
}
```

The rule, which determines the workflow runs allowed to authenticate, also keeps its fields: `name`, `issuer_id`, a `match` object (`subject_prefix`, `audience`, `claims`), a service account `target`, `workspace_id`, `oauth_scope` and `token_lifetime_seconds`. By either route, match only the runs you intend to trust.